An e-learning company generates quiz questions for its courses in bulk. The developer's Rust job submits the prompts to Claude, pauses for a guessed length of time and then goes looking for answers. She wants it to know when the work is really over.

With the Message Batches API, a batch reports its state in `processing_status`, and it may take up to 24 hours, so a fixed pause is unreliable. In the Claude API Rust SDK, she polls until the status is `MessageBatchProcessingStatus::Ended`:

```rust
let batches = client.messages().batches();
let mut batch = batches.create(requests).await?;

while batch.processing_status != MessageBatchProcessingStatus::Ended {
    tokio::time::sleep(std::time::Duration::from_secs(60)).await;
    batch = batches.retrieve(&batch.id).await?;
}
```

Each pass waits 60 seconds, then `retrieve` fetches a fresh copy of the batch and replaces the old one, which is why `batch` is declared `mut`. The sleep needs tokio's `time` feature, added with `cargo add tokio --features time`.